An idle subagent is not always a finished one. In Claude Managed Agents (beta), a thread goes idle when it awaits input, and also when it pauses at the session's shared budget, which `stop_reason: budget_reached` reports. Code draining a per-thread stream therefore exits at the idle signal and then reads the reason, as it would for a session-level idle. In the Python SDK:

```python
stream = client.beta.sessions.threads.events.stream(tid, session_id=sid)
for ev in stream:
    if ev.type == "session.thread_status_idle":
        print(ev.stop_reason)
        break
```

The exit event for this loop is `session.thread_status_idle`.